Nobody on the team behind a sports-stats chatbot remembers every spot that tweaks a request: a timestamp in the prompt here, a trimmed tool list there. They plan to adopt Claude Opus 5.5 and would rather not read the whole codebase by hand.

Opus 5.5 has preserved thinking, which ties each resent thinking block (earlier reasoning) to what came before it. If that content changes, the block fails the prefix check and the request can get a 400 error. Claude Code can check the code. Run `claude update`, then enter this prompt in the repository that builds the Claude API requests:

```text
/claude-api preserved-thinking-migration
```

The code to fix is any that changes `system`, `tools`, or an earlier message between requests. A different agent can be asked to fix those same places, given Anthropic's guidance on changing tools or instructions without failing the prefix check.